On her first Monday as a security analyst, Amara inherits a long backlog of failed compliance checks in Vanta and has no idea where to begin. Working down the list from the top could cost her days on items that matter less.

The Vanta plugin for Claude has a skill for this problem, called List Tests, one of the two specialized skills it includes to start. List Tests prioritizes failing compliance tests by framework, cloud provider, or status. Its stated purpose is to let users know what to tackle first.

Amara uses the plugin by asking in plain language after installation. One of the example prompts on the plugin's listing fits her situation: "Show all my most important failing tests". Once she has chosen a test, the plugin's other skill, Fix Test, is the one that writes the remediation code.